A developer setting up Claude through AWS's partner-operated platform will find two documented integrations, and a single preposition separates their titles. The identifier `bedrock-runtime` goes with "on": Claude on Amazon Bedrock. The identifier `bedrock-mantle` goes with "in": Claude in Amazon Bedrock. The two together make up the documented ways of using Claude on the Amazon Bedrock platform.